A developer gave his agent a wide permission rule for reading files, then asked his host app to fetch a file from a folder elsewhere on the disk. He got back `null` and assumed something was broken.

That result is expected in the TypeScript Agent SDK, because `readFile()` serves a narrower set of files than the Read tool. It serves regular files inside one of the session's working directories, such as `cwd` and `additionalDirectories`, and a few of Claude Code's own files for the session, such as tool results. For anything else the call resolves with `null`.

A broad `Read` allow rule doesn't open the rest of the filesystem to `readFile()`. To fetch that file, its folder has to be one of the session's working directories. Even there, `Read` deny and ask rules still block a matching path.